**How much HTML changes between the sign-in and billing buttons?**

*I'm hoping to build one component for both Claude buttons. Before I do, what does the billing one actually look like in markup?*

A shared component fits, because only the `href` and the words differ between Anthropic's two samples for Claude Platform OAuth, a beta service. The Linked billing version, with the logo's path data abbreviated as `...`, is:

```html
<a class="claude-button" href="/claude/billing/link">
  <svg xmlns="http://www.w3.org/2000/svg" viewBox="0 0 24 24" width="20" height="20" aria-hidden="true">
    <path fill="#D97757" d="..."/>
  </svg>
  Link your Claude organization
</a>
```

The sign-in sample has the same anchor, class, and logo, with `/auth/claude` and "Sign in with Claude" in those two spots. Both need Anthropic's button CSS.